Delegated permissions are the access model of the Microsoft 365 connector for Claude with work or school accounts: Claude acts with the signed-in user's own access. A user reaches only the Microsoft 365 data they already have permission for, cannot bypass SharePoint sharing settings or folder permissions, and cannot open other users' private files or emails. The connector does not itself evaluate Microsoft Purview data loss prevention (DLP) policies.